**Telescope logs and the one exception among always-on models**

An observatory's script has Claude Mythos Preview sort nightly telescope logs. The engineer sends `thinking: {"type": "disabled"}` to keep the job brief, and the Claude API rejects it with a 400 `invalid_request_error`:

```text
"thinking.type.disabled" is not supported for this model. Thinking defaults to adaptive mode when not specified; use "thinking.type.enabled" with "budget_tokens" for extended thinking.
```

Claude Mythos Preview keeps thinking always on, so `"disabled"` is refused. The engineer fixes the script as on any always-on model: he removes the `thinking` field, gets adaptive thinking, and can lower the effort level to cut cost or latency.

The message differs from the usual one because Claude Mythos Preview is the only always-on model that accepts extended thinking. Sending `thinking: {"type": "enabled", "budget_tokens": N}` is therefore an option here and on no other always-on model.